Solving engineering problems, triaging support tickets, summarizing survey responses and connecting insights across regulatory filings are examples of four different kinds of work. Anthropic groups them as coding, customer support, productivity and financial analysis, in that order. These four are the use cases that Anthropic sets out for Claude, with no particular model version attached, on its page for Claude in Microsoft Foundry.